**`user.interrupt` during an MCP elicitation (Managed Agents on Amazon Bedrock, beta)**

A `user.interrupt` that reaches a thread waiting on an `agent.mcp_elicitation` ends the wait. That elicitation event signals that an MCP server needs a person to act before completing a tool call. After the interrupt, the pending tool call finishes with an error result. Any `user.mcp_elicitation_response` sent after that point is not applied by the service.